**Handover memo: splitting duties between an operator and an administrator**

On Claude Models on Google Cloud (Anthropic managed), our work divides into deployments, which Dana operates with `roles/claude.user`, and encryption key registrations, which Lee manages with `roles/claude.admin`.

**Dana's routes** (permissions in both User and Admin):

- Trigger a run: `POST /v1/deployments/{deployment_id}/run`, `deployments.run`
- Pause: `POST /v1/deployments/{deployment_id}/pause`, `deployments.pause`
- Unpause: `POST /v1/deployments/{deployment_id}/unpause`, `deployments.unpause`
- Edit: `POST /v1/deployments/{deployment_id}`, the only route under `deployments.update`
- Archive: `POST /v1/deployments/{deployment_id}/archive`, `deployments.archive`

Colleagues who just follow results need only `roles/claude.viewer`, since `deployments.get` covers `GET /v1/deployment_runs` and `GET /v1/deployment_runs/{deployment_run_id}`.

A finished deployment is archived, because deployments have no delete permission. Dreams, a research preview feature, likewise offers `dreams.archive` without a delete. Memory stores allow either ending, and Dana's role covers both: `memoryStores.archive` for `POST /v1/memory_stores/{memory_store_id}/archive` and `memoryStores.delete` for `DELETE /v1/memory_stores/{memory_store_id}`.

**Lee's routes** (Admin only among the predefined roles):

- Create a registration: `POST /v1/organizations/external_keys`, `externalKeys.create`
- List or read: `GET /v1/organizations/external_keys` (`externalKeys.list`) and `GET /v1/organizations/external_keys/{external_key_id}` (`externalKeys.get`)
- Change one: `POST /v1/organizations/external_keys/{external_key_id}`, `externalKeys.update`
- Remove one: `DELETE /v1/organizations/external_keys/{external_key_id}`, `externalKeys.delete`

Lee can cover for Dana, because Admin contains everything in User. The reverse fails: with User or Viewer alone, every key route returns HTTP 403. To review Lee's calls, search the Admin Activity audit logs, where Google Cloud records all five key routes.